**Troubleshooting: empty columns in reports after an SDK or CLI upgrade**

*What you see.* A reporting job that reads the Admin API or the Claude Enterprise Analytics API runs after an upgrade, but some columns are blank, or code that names certain response fields no longer matches the SDK's types.

*Why it happens.* The new major versions of the Anthropic SDKs and the `ant` CLI send `anthropic-version: 2026-10-21`, where earlier versions sent `2023-06-01`. Responses in `2026-10-21` omit the old names of renamed fields. Those names are also gone from the SDK types and from the CLI's output.

*How to fix it.* Find the missing value and read the new field.

| Missing value | Where it appears | Stop reading | Read |
| --- | --- | --- | --- |
| User email | Analytics per-user usage and cost reports | `actor.email` | `actor.email_address` |
| Activity rows | Analytics activity summaries | `summaries` | `data` |
| Rate-limit group | Admin organization and workspace rate limits: list, and the response to setting a workspace's limits | `group_type` | `group.type` |
| A group's roles | Admin RBAC groups: create, list, retrieve, update | `roles` | `role_ids` |
| A member's group | Admin RBAC group members: list, add, response to removal | `group_id` | `rbac_group_id` |
| Role label | Admin RBAC roles: list, retrieve | `name` | `display_name` |

RBAC stands for role-based access control.

*A mistake to avoid.* A project-wide search and replace of `group_type` goes too far. Only the response field moved to `group.type`. The `group_type` query parameter on the rate-limit list endpoints keeps its name, so requests that filter with it need no edit.